**Who the HIPAA-ready Claude Enterprise offering is for**

The HIPAA-ready Claude Enterprise offering, available on Enterprise plans only, is designed for HIPAA-covered entities and their business associates. Its intended users are:

- healthcare providers such as hospitals, clinics, and physicians
- health plans and insurers
- healthcare data processors
- business associates that handle protected health information (PHI) on behalf of covered entities
- other HIPAA-regulated entities

Any organization that will process PHI through Claude needs this offering together with a Business Associate Agreement (BAA).